With a fresh summary in hand, the developer of a community-theater rehearsal scheduler is unsure where it goes. Pasting it into the system prompt or tacking it on at the end both seem plausible.

After a Claude API compaction (beta, header `compact-2026-09-04`) that leaves recent turns out, the next request's `messages` follow a fixed order: the compaction block, then the kept turn, then a new `user` message. In Python the block returns as an assistant message. Here `summary` is the compaction response for `history[:2]`:

```python
history = [
    {"role": "assistant", "content": summary.content},
    *history[2:],
    {"role": "user", "content": "Can we fit a dress rehearsal on Friday?"},
]
```

The summarized messages aren't sent again. On models with preserved thinking, such as Claude Fable 5.1, thinking in the kept turn stays valid only if that turn directly follows the block unchanged and `system` and `tools` stay the same.